# How to prepare and launch a web-to-desktop task in Python

Some jobs begin on a webpage and finish in a desktop application. The Anthropic Python SDK's browser and computer toolsets, both in beta, let one request cover both halves.

**1. Gather what the SDK doesn't ship.** It contains no browser, no desktop, no ready-made driver and no URL policy. The driver is the code that operates the browser or desktop. Take one from a partner integration or implement your own.

**2. Write your checks.** `url_policy` is your URL policy for `navigate` calls. `confirm` is your callable that approves or refuses each call. A desktop driver that implements `type`, `key` or `hold_key` raises a configuration error without `confirm`, unless `configs` turns those tools off.

**3. Hand both instances to the tool runner.** Below, `client` is your SDK client, `MyBrowser` and `MyDesktop` are your driver classes, and `backend` and `display` are what they control.

```python
with (
    MyBrowser(backend, url_policy=url_policy) as browser,
    MyDesktop(display, confirm=confirm) as desktop,
):
    runner = client.beta.messages.tool_runner(
        model="claude-opus-5-6",
        max_tokens=1024,
        tools=[browser, desktop],
        messages=[
            {
                "role": "user",
                "content": "Copy the heading on example.com into the open text editor.",
            }
        ],
        stream=True,
        run_tools_eagerly=True,
    )
    for stream in runner:
        print(stream.get_final_message())
```

**4. Read the output.** With `stream=True`, the loop yields streams, and `stream.get_final_message()` returns each finished message. `run_tools_eagerly=True` is there so that a call can begin before the response has ended.

**5. If your application is async,** look up `BetaAsyncAbstractBrowserToolset20260801` and `BetaAsyncAbstractComputerToolset20260801`. The Python SDK's browser and computer toolset guides cover these async classes.